The `tools` parameter of `client.messages.create` in the Anthropic Python SDK takes a list of tool definitions, so one Claude API request can offer several tools at once. In the Claude Cookbook's extended thinking example for Claude Sonnet 5.5, the list holds a `weather` tool with a required string `location` and a `news` tool with a required string `topic`. The code below is shortened from that example.

```python
tools = [
    {
        "name": "weather",
        "description": "Get current weather information for a location.",
        "input_schema": {
            "type": "object",
            "properties": {"location": {"type": "string", "description": "The location to get weather for."}},
            "required": ["location"],
        },
    },
    {
        "name": "news",
        "description": "Get latest news headlines for a topic.",
        "input_schema": {
            "type": "object",
            "properties": {"topic": {"type": "string", "description": "The topic to get news about."}},
            "required": ["topic"],
        },
    },
]

response = client.messages.create(
    model="claude-sonnet-5-5",
    max_tokens=16000,
    tools=tools,
    messages=full_conversation,  # conversation history
)
```